An MCP server whose host is absent from `allowed_hosts` causes Claude Managed Agents (beta) to reject a session creation request, provided the environment uses `limited` networking and `allow_mcp_servers` remains at its default of off. Adding the server after the session exists does not avoid the test. Managed Agents repeats it for any session update that changes the MCP server field, `mcp_servers`, which is written `mcpServers` in Java and PHP, `McpServers` in C#, and `MCPServers` in Go.